**I'm new to Zoom's Meeting SDK on iOS. I assumed you initialize the SDK first and sort out camera and mic access later. Is that how it's meant to go?**

The order is the reverse, according to the iOS lifecycle workflow guide in the Zoom plugin for Claude (partner-built, in the anthropics/knowledge-work-plugins repository). Its first step is app launch and permission strategy. That step covers camera and microphone permissions, and it can also include preparing the share path, which the guide marks as optional. SDK initialization and auth callbacks are the second step, so the guide has you settle your permission strategy before the Meeting SDK is initialized.